The effort setting in the Claude API governs two things about thinking, the work Claude does on a problem before answering: how readily Claude starts it and how deep it goes. Raising effort is the remedy for shallow answers. Lowering it suits routine requests that are too expensive or too slow. When just one turn is unusually hard or unusually routine, a developer can steer thinking from the prompt for that turn.